`requires_action` is a value of `stop_reason.type` on the `session.status_idle` event in Claude Managed Agents (beta). It means the session is waiting on the client, so the turn has not ended and the event loop has to continue reading the stream. A TypeScript loop checks for it before exiting:

```typescript
case "session.status_idle":
  if (event.stop_reason.type !== "requires_action") break loop;
  break;
```

`loop` is the label on the enclosing `for await` statement. Leaving out the condition and exiting on any idle event is a bug.